"Locked to a tokenizer" describes the fixed relationship between a language model such as Claude and the vocabulary of token IDs it was trained with. The vocabulary is baked into the model and cannot be changed after training. The model only ever learned what a token ID such as 4062 means, not what a word such as "quick" means.